The `study-plan` skill in the claude-for-legal Law Student plugin from Anthropic starts by loading the student's profile from this file:

```
~/.claude/plugins/config/claude-for-legal/law-student/CLAUDE.md
```

From it the skill takes the bar jurisdiction, exam format, bar date, current classes (for non-bar use), weak MBE and essay subjects, prep course and target study hours per day. It then loads `study-plan.yaml` from the same folder if that file exists. The instruction for an existing plan file is "extend, don't overwrite".